**Will my date parameters survive a move from the Claude Enterprise usage and cost reports, or do I get a different history window?**

The window is identical: the Usage and Cost Analytics API (beta) keeps the same earliest date, the 456-day lookback and the 31-day maximum span per request.

Requests that use time buckets face two stricter rules. First, `ending_at` is required whenever you set `time_bucket_width`, whereas `usage_report` and `cost_report` let you omit it alongside `bucket_width`. Second, per-minute (`1m`) buckets can cover at most 24 hours in one request, down from as much as 31 days on those two legacy endpoints. Three days of per-minute data therefore takes three requests, each with an explicit `ending_at`.